**Q: I'm building a little dashboard to track consumption per run in Claude Managed Agents. I've been watching the status events and can't work out where the usage numbers come from. Which event should I look at?**

Look at `span.model_request_end`. Usage for a Claude Managed Agents session, which is one run of an agent, is reported on those events. Add a case for `span.model_request_end` to the loop that reads the session's event stream and record the usage from each one you receive.

The status events you have been watching serve a different purpose. `session.status_idle` and `session.status_terminated` tell your loop when to stop. Open the stream before sending the kickoff event, as with any Managed Agents session.